**Surprised to see my Claude Managed Agents agent searching the web. I never enabled that. My tools entry is just this:**

```json
{ "type": "agent_toolset_20260401" }
```

That entry is what enabled it. In Claude Managed Agents, a bare `agent_toolset_20260401` turns on all eight built-in tools, and `web_fetch` and `web_search` are among them.

The environment may not stop them either. Of the environment's `networking` choices, only `limited` restricts those two web tools. To switch them off, name them in the toolset's `configs`:

```json
{
  "type": "agent_toolset_20260401",
  "configs": [
    { "name": "web_fetch", "enabled": false },
    { "name": "web_search", "enabled": false }
  ]
}
```